**`detect_fraud_ring` custom tool**

`detect_fraud_ring` is the graph tool of the Claude Cookbook fraud review agent, which runs on Claude Managed Agents with MongoDB Atlas. It takes a required `account_id` and traces that account's sender-to-recipient chain for circular-flow, mule or layering patterns. Its Python handler builds a `$graphLookup` pipeline, with `max_depth` defaulting to 4, and returns a ring summary:

```python
def tool_detect_fraud_ring(coll, account_id, *, max_depth=4) -> dict:
    pipeline = build_graph_pipeline(account_id, max_depth=max_depth, collection=coll.name)
    docs = list(coll.aggregate(pipeline))
    return _jsonable(summarize_ring(docs[0] if docs else {"chain": []}, seed_account=account_id))
```

`build_graph_pipeline`, `summarize_ring` and `_jsonable` are helper functions from the same cookbook.